**Daily plugin updates from user-added marketplaces, and how to stop them**

About once a day, unmodified plugins in a third-party (3P) deployment of Claude Desktop can update on their own and pick up new hooks and programs. This affects marketplaces that users add in the Claude tab, and newly added ones have the behavior switched on from the start. Administrators can prevent it with `disableNonessentialTelemetry`. `disableAutoUpdates` prevents it as well, at the price of halting app updates. The feature behind these updates, released on 2026-12-31 in v20.12914.0, is called "Sync automatically".